**Test connection in Claude Desktop's Add SSH connection dialog**

**Test connection** makes Claude Desktop connect to the remote machine you entered for an SSH session. Three dialogs can appear while it connects. At `Connect to SSH host?`, select **Connect** only for a host that you trust. At `Connect to <host> for the first time?`, check the host key, which proves which machine you're reaching, before you select **Trust and connect**. A login prompt appears if `ssh` needs one, and it takes a password, key passphrase, or one-time code.